A single page fetch, a real-time lookup and a round of live research are all immediate requests for web data. To serve them, Claude can use a skill that pulls content from any URL, searches the web, finds a site's URLs through site mapping, and crawls whole website sections in bulk. Those abilities, as stated in the Claude marketplace listing, belong to the Web Expert skill of the Nimble plugin.